The concept-map template, part of the playground skill in Anthropic's Playground plugin, describes how edges and tooltips work on the canvas. An edge is a connection between two nodes: the user clicks node A, then clicks node B, and an arrow is drawn between them with the selected relationship type. A tooltip appears on hover as a div positioned absolutely over the canvas, and it shows description text.